# Deciding What to Do After an srt Windows Install or Startup Problem

The Windows (alpha) install of Anthropic Sandbox Runtime (`srt`) has an elevated step followed by a profile grant, which is on-disk read access to the tool directories of a user's profile. The grant runs without elevation as the user whose process called `windows-install` (`installWindowsSandbox()` / `installWindowsSandboxAsync()`), and it covers that user's profile. Another administrator answering the elevation prompt does not change who makes it or whom it is for.

**If `profileGrant` is `{ applied: true, userSid, result }`,** the grant was applied.

**If `profileGrant` is `{ applied: false, reason }`,** read `profileGrant.reason`. No grant is applied when the install runs as another account on someone's desktop (an administrator's elevated prompt, `runas`), as a service account, or where the session's owner cannot be determined. The person using the session should then run the install, or `grantWindowsProfileRead({ srtWin })` (`srt-win profile grant`), as themselves.

**If the install throws `profile_grant_failed`,** the grant failed or timed out and is recorded as incomplete, although the account and filters are installed. To finish it, let the next `initialize()` do so, reinstall, or call `grantWindowsProfileRead()`. To stop it, call `forgetWindowsProfileRead()`.

**If it throws `profile_grant_blocked_by_session` or `profile_operation_in_progress`,** the grant was not attempted, because sandbox sessions or commands were running (the first error) or another profile operation was (the second). The account and filters are in place, nothing was written, and any earlier grant is still the current one.

**If `initialize()` fails on the egress check,** its probe was not blocked by the egress fence, the network filters on the sandbox account. The check runs under the write-restricted token that sandboxed commands receive. Once passed, it is remembered for the rest of the process, until a re-install changes the sandbox account or a session requests the other loopback mode through `network.allowLocalBinding`.